Only the contents of one server appear in the webpage that a self-hosted Claude Managed Agents server serves at its API address. An agent or session that isn't on that server doesn't show up. This webpage is called the console on your server, and despite the similar name it is not the Claude Console at platform.claude.com.